**The connection ID in the Claude Console**

The connection ID identifies a connection between a customer's Claude organization and an operator's user profile in Linked billing (Claude Platform OAuth, beta). The code exchange returns it as `connection_id`, and the operator stores it with the customer's record. The same ID appears in the Claude Console: the app's **Overview** tab lists each customer under **Linked customers** together with it. The displayed value should equal the stored one.